Five things about web search can be set when a Claude Managed Agents agent is defined in Terraform, and none is mandatory: which domains results may come from (`allowed_domains`), which domains are kept out (`blocked_domains`), whether the tool is on (`enabled`), whether calls are auto-approved or need confirmation (`permission_policy`), and an approximate location for localizing results (`user_location`). The Anthropic Terraform provider groups them in its `anthropic_beta_agent` resource under `tools.agent_toolset_20260401.configs.web_search`.

```terraform
# inside tools.agent_toolset_20260401.configs.web_search
enabled           = true
blocked_domains   = ["ads.example.com"]
permission_policy = { always_ask = {} }
```